**Allow the built-in browser switch in the Enterprise Admin Console**

**Allow the built-in browser** is the switch that turns on the built-in browser for organizations that manage Claude Desktop on third-party (3P) from the Enterprise Admin Console. It's on claude.ai in **Organization settings**, on the **Capabilities** page of the **Desktop 3P** section, under **Built-in browser**. Users get the change when they restart Claude Desktop. These organizations control the browser from the console rather than with configuration keys. They also need to allow `releases.claude.com` through their firewall for the site safety check.